A procurement manager at a manufacturer reviews several supplier contracts each quarter with Claude. Before every review he types out the same background: the terms that the company normally accepts, the terms that it will never sign, and the checklist that he judges agreements by.

A Claude Project is the place for that material. Projects let a user upload relevant context and set instructions that Claude follows in each project chat. The manager uploads three things once:

- contract standards,
- deal-breakers,
- review criteria.

Claude remembers them for every future contract review within that project, with no re-explaining. When the next supplier agreement arrives, he opens a chat in the project, adds the contract and asks for the review. He starts these reviews inside the project, since that is where the uploaded standards are remembered.